Mei has one set of access for Claude that needs to reach the engineering workspace and a single finance channel in another workspace. She would rather do the whole job on one screen than visit each destination in turn.

In Claude Tag, that set is a bundle, and its own page lists where it applies. As an Owner or a Claude Tag admin, Mei goes to `claude.ai/admin-settings/claude-tag` and follows these steps:

1. On the **Bundles** tab, open the bundle.
2. Under **Where it applies**, turn on the switch for the engineering workspace. **Slack** has a switch there too, for reaching every connected workspace and channel.
3. For the finance channel, select **Add place**, pick the channel under **Where**, and select **Add**.
4. Select **Save changes**.

The change takes full effect in new threads only, so she checks it in a fresh top-level thread.